**Would low effort let `thinking: {type: "disabled"}` through?**

*Claude Opus 5 allowed disabling thinking at `high` effort or below. Same rule on Claude Fable 5.2?*

No. Claude Fable 5.2 returns a 400 error for `thinking: {type: "disabled"}` at every effort level, since its adaptive thinking is always on. Take the field out and let lower effort levels be your control on token spend.

Two other parts of that code need attention. `max_tokens` covers thinking plus response text, so a value sized for Claude Opus 5 without thinking deserves another look. And positional reads such as `content[0].text` stop being reliable, because `thinking` blocks come first in the response. Choose content blocks by their `type` instead.